Months ago, Yuki's team wrote project instructions for Claude Code and never touched them again. The team has since switched test runners, and Claude has now made the same date-formatting mistake twice. Yuki wants a maintenance routine that people will follow.

`CLAUDE.md`, the markdown file that Claude Code reads automatically each session, should be treated as a living onboarding doc rather than a spec. Four moments call for an update. After `/init` generates a draft, review it once to clean it up. When Claude gets something wrong twice, a rule is missing, so add one line that addresses it. When conventions change, such as a new framework, test runner or set of lint rules, update the file. Once a quarter, skim it and delete anything stale, since outdated instructions are worse than none. Yuki replaces the old test command and adds one line about dates.